**Why playable ads are a volume problem: the case of Sett**

A playable ad is an interactive mini-game that shows a mobile game's appeal in seconds and is used to acquire new users. Sett, a 45-person software company based in Tel Aviv, builds these ads with AI. Anthropic's case study on Sett reports that the company serves nearly 50 game studios, ranging from mid-size publishers to top-grossing enterprise studios.

The market these studios work in has a basic difficulty, according to the case study: nobody can predict which ad creative will win. The only way forward is to explore widely, testing dozens of concepts to find the few that drive performance. That approach collides with production cost, because making one high-quality playable ad by hand can take a month or more.

Sett's customers spend hundreds of thousands to millions of dollars each month on user acquisition, running campaigns across Meta, AppLovin, Unity and Google. Just to discover which concepts perform well enough to justify scaling ad spend behind them, they need dozens of playable ads monthly. They had tried hiring agencies and had tried growing their internal teams, and neither produced enough creative diversity to find winners consistently.

Automating this work required more than correct code, since the ad also has to appeal to players. Yoni Blumenfeld, Sett's CTO and Co-Founder, described the requirement this way: "We needed a model that could go beyond pure logic to understand abstract concepts like 'taste' and create an end product that is genuinely attractive and fun for users."